Under which role does a returned compaction block re-enter the conversation? It goes back as an `assistant` message whose content is `summary.content`, placed first in the list where the summarized messages used to be. Turns appended after the request was sent remain behind it. With the Claude Python SDK and the background compaction beta, where `sent` is the message count recorded at launch, a short helper named `swap_in` handles this:

```python
def swap_in(history, summary, sent):
    if summary.stop_reason == "compaction":
        history[:sent] = [{"role": "assistant", "content": summary.content}]
```